# Questions about browser sign-in for Claude Code on Amazon Bedrock

**My IAM Identity Center region differs from my Bedrock region. Is that a problem?**
No. For an AWS SSO profile, Claude Code requests role credentials from whichever IAM Identity Center region the profile's `sso_region` names. Amazon Bedrock can run in another region.

**Can I use my AWS Management Console sign-in?**
Yes. Run `aws login` and complete the sign-in in your browser. The command requires AWS CLI 2.32.0 or later.

**How long does an `aws login` session last?**
It is valid for up to 12 hours. After that, run `aws login` again.

**Claude Code keeps credentials in memory. What happens if the API rejects them?**
A credential error from the API empties Claude Code's in-memory credential cache. The retry then resolves fresh credentials from the AWS default credential provider chain.

**My MFA sign-in through `aws-vault` takes more than a minute. What can I change?**
Resolving the chain to fill the cache is limited to 60 seconds. For an interactive sign-in that really needs longer, such as browser-based SSO with MFA through a wrapper like `aws-vault`, set `CLAUDE_CODE_AWS_CHAIN_RESOLVE_TIMEOUT_MS` to a larger value in milliseconds. For example, `180000` allows three minutes.

**Is the `/setup-bedrock` wizard time-limited as well?**
Yes, unless you authenticate with an Amazon Bedrock API key. For other methods, the same limit covers each AWS call the wizard makes to verify credentials, plus the credential lookup ahead of each model check. A credential verification check that runs over fails with `Timed out after 60s waiting for AWS`.